**Q: I'm setting up my first smart report on Claude Enterprise and wanted to limit it to marketing, but there's no team picker anywhere. Did I miss a setting?**

Most likely your organization has nothing to filter on yet. The option to select a specific team or department when creating a Claude smart report shows up under one of two conditions: your organization has at least one RBAC group (a group that uses role-based permissions), or it uses SCIM provisioning and the user payload contains department or cost center fields.

To meet the first condition, create a group manually in Organization settings > Groups, or sync groups from your identity provider with SCIM directory sync. To meet the second, pass department and cost center from your identity provider as SCIM attributes.